A language-exchange app asks the model for one string like "Spanish chat|Thu 6pm|ana,li|weekly x8" and splits it with regular expressions that keep breaking.

Tool definitions on the Claude API take an `input_schema`, a JSON Schema object that can include arrays, nested objects and optional fields. The `create_calendar_event` tool in Anthropic's Python agent tutorial, used with `claude-opus-5-6`, fits this case:

```python
"input_schema": {
    "type": "object",
    "properties": {
        "title": {"type": "string"},
        "start": {"type": "string", "format": "date-time"},
        "end": {"type": "string", "format": "date-time"},
        "attendees": {
            "type": "array",
            "items": {"type": "string", "format": "email"},
        },
        "recurrence": {
            "type": "object",
            "properties": {
                "frequency": {"enum": ["daily", "weekly", "monthly"]},
                "count": {"type": "integer", "minimum": 1},
            },
        },
    },
    "required": ["title", "start", "end"],
}
```

Only `title`, `start` and `end` are required. `attendees` is an optional list of email strings. The optional `recurrence` object allows three frequencies and an integer `count` of at least 1. The arguments arrive as structured `input` in the `tool_use` block.